**I'm pushing thousands of calls per second at my MCP server with the Inspector CLI and I suspect the load generator, not the server, is the limit. Is that plausible?**

It is. The MCP Inspector runs in Node, and a single Node process can only go so far, so under heavy load the Inspector may become the bottleneck before your server does. The CLI's fix is `--load-workers <n>`, which divides one load run among `n` generator processes.

This example keeps 400 calls in flight at 4000 calls per second for 60 seconds, using 4 processes:

```bash
mcp-inspector --cli https://example.com/mcp --method tools/call --tool-name search \
  --tool-arg query=mcp --load --load-concurrency 400 --load-rate 4000 \
  --load-duration 60 --load-workers 4
```

The flag works only with HTTP and SSE servers.